**Require approval for each search (Claude for Government)**

**Require approval for each search** is an Integrations setting on the Claude for Government admin portal's **Config** page. While it is on, which is the default, approval is required each time Claude uses web search in Claude Desktop or Claude Code. Switching it off hands the decision to members: each one chooses whether to approve every search or to allow searches automatically.